# Design note: from a local Contextual Retrieval prototype to a Bedrock Knowledge Base

**Goal.** Improve retrieval for a Retrieval Augmented Generation (RAG) application, in which Claude answers from our documents, by adopting Contextual Retrieval. The method adds relevant context to each document chunk before indexing it. This note relies on the Claude Cookbook guide "Enhancing RAG with contextual retrieval", published September 13, 2024.

**Phase 1: local prototype.** One engineer runs the guide in Python. The resource needs are Python 3.8+, 4GB+ of available RAM and roughly 5-10 GB of disk for vector databases. The expected completion time is 30-45 minutes, and API usage for the full dataset costs about $5-10.

**Open question: Contextual BM25.** The context written for each chunk is not limited to embeddings. It can also be used with BM25 search in a hybrid arrangement called Contextual BM25, which further improves retrieval performance. Docker is optional for the guide overall and is listed for BM25 search, so the engineer should have it installed and running to try this stage.

**Phase 2: Amazon Bedrock.** Contextual Retrieval can be used with AWS Knowledge Bases, though some customization is required. AWS provided code that eases this work:

1. Take the Lambda function code from `contextual-rag-lambda-function`; the main code is `lambda_function.py`. The function adds context to each document.
2. Deploy the function.
3. Choose it as the custom chunking option when configuring the Bedrock Knowledge Base.

**Alternative considered.** GCP Vertex AI APIs also support the method with a bit of customization. We chose Bedrock because the Lambda code gives us a starting point. Anthropic or the AWS or GCP account team can be contacted for guidance.